The 6-year retention window applies to activity records in the Claude Compliance API's Activity Feed, including the records about a file that has since been deleted. It does not preserve the file itself. From the moment of deletion the content is gone, and only the activity entries that concern the file can still be read during that window.